**Context editing and compaction both make the transcript smaller. What actually separates them?**

Method and trigger. Context editing deletes: it clears old tool results and thinking blocks according to thresholds you can configure, and it writes no summary. Reach for it when a Claude API agent's context has gone stale over many turns, for instance with file listings it read long ago or reasoning it has finished with.

Compaction condenses: earlier context is summarized server-side into a compaction block. Its trigger is size, namely a conversation likely to reach or exceed the context window limit.

Staleness points to editing, and an approaching limit points to compaction. Both operate within a single session, and an agent can use them together.